**What's `AsAny()` for? I see it on every content block in Go code that calls Claude.**

It gets you the specific kind of block. In the Claude Go SDK, each item in `resp.Content` is a `ContentBlockUnion`, a flattened struct, and `block.AsAny()` returns the concrete variant it represents. You then assert or switch on that value. For reply text, assert to `anthropic.TextBlock` and read `.Text`:

```go
if text, ok := block.AsAny().(anthropic.TextBlock); ok {
    fmt.Println(text.Text)
}
```

For tool calls, use a type switch with a case on `anthropic.ToolUseBlock`:

```go
switch variant := block.AsAny().(type) {
case anthropic.ToolUseBlock:
    fmt.Println(variant.JSON.Input.Raw())
}
```

Inside that case, `variant.JSON.Input.Raw()` is the call's input as a raw JSON string.